**Two sets of OAuth rules disagree for my login request. Which wins: the general Claude OAuth rules or the sign-in ones?**

The sign-in rules win for any sign-in request. Signing in with Claude (a beta feature) has a lot in common with Linked billing, the other Claude OAuth feature: the two share endpoints, client authentication, token requests, lifetimes and redirect URI rules, which make up the general OAuth endpoints and parameters. Treat those shared rules as your baseline. Wherever a sign-in-specific rule says something different, apply the sign-in one to requests that sign a person in. For example, `connection_type` belongs to the general authorization parameters, yet a sign-in request leaves it out.